The Refusal categories reference on Claude Platform is organized around the values of the refusal category, which a Claude API refusal carries. For every value it defines three things: what the value covers, which models return it, and how to handle it. A developer who encounters a particular category on a refused request can look up that value and find its scope, the models associated with it and the handling for it.